**Q: I built a plugin for Claude. Is there an official way to get it listed in the Claude directory?**

Yes. Anthropic launched a new submission portal for this purpose, and developers on paid Claude plans can now use it to submit plugins to the Claude directory. The paid plan is the condition to check first, because the portal is offered to developers on those plans. Through the portal you send in your plugin, which is then validated and safety-scanned, and you follow its review status there. After approval, the timing of publication in the Claude directory is your decision.